Judging Claude's work is easiest on a job the user already understands, because they know what "good" looks like and can spot at once both Claude's strengths and the places where it lacks context only they can give. For that reason, the choice of a real, well-known task is one of the first-session steps that Anthropic growth marketing lead Austin Lau recommended in June 2026 for Claude Cowork.